Max output divides the six Claude models that have 200K tokens of context into two groups. The lower cap, 32K tokens, belongs to Claude Opus 4 and Claude Opus 4.1, both retired apart from certain cloud platforms. The higher cap, 64K tokens, covers Claude Haiku 4.5 and Claude Opus 4.5, and also Claude Sonnet 4 and Claude Sonnet 4.5, the two Sonnet versions that are retired with exceptions on specific cloud platforms.